**Refreshing repository files in moved Cowork work**

Suppose repository files in a Cowork project have become plain files that Claude Desktop no longer checks against GitHub. That is the result of exporting your work, or of your organization changing the organization ID it sets for the app: the copies move with you but lose their tie to the repository. Adding the repository once more gets current versions, which appear alongside the older ones. This behavior applies to GitHub file copies, available where an organization runs Claude Desktop with its own model provider and the GitHub connector.